The Claude model family approach was described as an advantage by Taylor McCaslin, Group Manager of Product, Data Science AI/ML at GitLab, in Anthropic's customer story on the DevSecOps company. McCaslin said: "Since we have AI-powered use cases across the entire software development lifecycle, we need an approach that enables us to choose the right model for the right use case. This makes the Claude model family approach a huge advantage for our team."